**A colleague told me that cobrowse PINs always have to be generated by Zoom. We already have our own PIN system, so are we stuck?**

Your colleague is mistaken. The Zoom Cobrowse SDK has a feature named Bring Your Own PIN (BYOP), which lets a developer use their own PIN system instead of Zoom-generated PINs. As the features reference in the partner-built Zoom plugin for Claude shows, it is configured with a `byop` object in the `ZoomCobrowse` constructor:

```javascript
const cobrowse = new ZoomCobrowse({
  sdkKey: SDK_KEY,
  token: token,
  byop: {
    enabled: true,
    pin: 'YOUR_CUSTOM_PIN'
  }
});
```

Setting `enabled` to `true` turns BYOP on. The string `'YOUR_CUSTOM_PIN'` is a placeholder, so replace it with the custom PIN from your system.